**Q: Quick way to fake a webhook to my Claude Code channel without setting up real CI? And what will I see?**

Send an HTTP POST from a second terminal. For a channel server named `webhook` listening on port 8788 (substitute your own port), loaded with `--dangerously-load-development-channels` during the research preview:

```bash
curl -X POST localhost:8788 -d "build failed on main: https://ci.example.com/run/1234"
```

If the server forwards the body along with the request path and method, Claude's context receives a `<channel>` tag:

```text
<channel source="webhook" path="/" method="POST">
build failed on main: https://ci.example.com/run/1234
</channel>
```

You won't see that raw tag on screen. The Claude Code terminal shows a one-line summary instead: `← webhook: build failed on main: https://ci.example.com/run/1234`. Claude then starts responding to the event.